Entering plan mode and beginning a task can happen in one line in Claude Code. Since version 2.1.72 (March 10, 2026), a user has been able to type the task description together with the mode switch, and work on it starts at once. For an authentication bug, that line is `/plan fix the auth bug`, which uses the optional description argument of the `/plan` command.